**Q: Doing a quick risk review before our team tries `/steward` in Claude Code. What about our hooks and that steward skill file in the repo?**

Both can cause code to run on your computer, with your credentials, during a watch, which is Claude's ongoing work on a pull request after `/ship` or `/steward`.

Your Claude Code hooks run without asking. A hook may run a file that Claude has edited, so the script it executes may differ from the one you last read.

The file `.claude/skills/steward/SKILL.md` holds a repository's instructions for watches, such as which checks matter and how to run the tests. Claude follows it if your checkout has one, and anyone who can merge to the repository can write that file.